After every policy edit, Helen, the Owner of a startup's Claude organization, messages the whole team asking them to quit and reopen Claude Code.

With server-managed settings, available on Team and Enterprise plans, most of those messages are unnecessary. Claude Code fetches the settings from Anthropic's servers at startup and polls for updates hourly during active sessions. Most updates apply to running sessions without a restart. Some apply only at the next launch, including `model` and OpenTelemetry exporter configuration, so Helen needs to ask for restarts only for keys of that kind.

One group of clients behaves differently. A client signed in through a Claude apps gateway fetches its settings from the gateway instead of Anthropic's servers, and it waits for that fetch before the session starts.